# Raw data on Electron in the Zoom plugin for Claude

The Zoom plugin is a partner-built Claude plugin in the `anthropics/knowledge-work-plugins` GitHub repository, meant for planning, building and debugging Zoom integrations. Its `meeting-sdk` skill includes an example page for the Zoom Meeting SDK on Electron, titled "Raw Data Pattern" and stored at `partner-built/zoom-plugin/skills/meeting-sdk/electron/examples/raw-data-pattern.md`. The page opens with a caution: "Raw data flows are advanced and require hardening."

A raw data flow, in that page's terms, is one in which an application subscribes to streams and handles the frames or samples that they deliver. Three typical use cases are listed for such flows. The first is local AI processing, the second is quality monitoring and the third is compliance capture.

The page gives a single pattern of four steps and does not vary it by use case. The application begins by enabling the raw data module, and it does this after the meeting has been joined. It then subscribes to the relevant streams. In the third step it transfers the frames or samples through a controlled IPC/data path, where IPC stands for inter-process communication, the passing of data between separate processes. The last step is to apply backpressure, buffering and clean shutdown handling. Backpressure means slowing or limiting incoming data when the receiving side cannot keep up, and buffering means holding data temporarily until it can be processed.